Forwarded metadata keys are the session metadata keys that a self-hosted Claude Managed Agents server forwards to get short-lived gateway tokens. If your server is set up this way, supply those keys when you create the session, because they are fixed afterward. An update that adds one, changes one, or removes one returns a `400` error.